A marketing lead, Amara, set up a claude.ai project for a product launch and wants to see who on the team has been chatting in it. Her company-wide usage export mixes that work with everything else.

A `project_id` filter on List User Activity (`GET /v1/organizations/analytics/users`, Claude API beta organization analytics) limits each member's row to their claude.ai chat activity in that one project. The value is the tagged id beginning `claude_proj_`:

```http
GET /v1/organizations/analytics/users?starting_date=2026-04-01&filter[]=project_id:{id}
```

This filter cannot be used together with `group_by[]` or with an `rbac_group_id` filter, so Amara gets per-member rows only. She will also see 0 for every count in `chat_cowork_unified_metrics.sessions`; sessions are not measured per project, so those zeros do not mean the team was idle. A Claude Enterprise plan and a `read:analytics` API key are required.